An organization that wants its own coding standards and patterns written down and maintained can define and manage them from Claude Code. This capability appears on the claude.com marketplace listing of a plugin for an AI code review agent that integrates with GitHub and GitLab. The plugin in question is Greptile.